`context-management-2025-06-27` is a beta header for Claude API requests, and sending it enables context editing. That feature, currently in beta, supports tool result clearing and thinking block clearing. The Python SDK takes the header value in the `betas` list of `client.beta.messages.create`:

```python
response = client.beta.messages.create(
    model="claude-opus-5-6",
    max_tokens=4096,
    messages=[{"role": "user", "content": "Search for recent developments in AI"}],
    tools=[{"type": "web_search_20250305", "name": "web_search"}],
    betas=["context-management-2025-06-27"],
    context_management={"edits": [{"type": "clear_tool_uses_20250919"}]},
)
```

This request turns on tool result clearing with its default settings.